**Q: I typed "build me an investment model" into Claude and wasn't sure what else to add. What should the request include?**

Describe the investment opportunity and what your partners need to see, and be specific on three things: the deal parameters, the key questions and the timeline. Parameters include stake size, entry and exit multiples, annual recurring revenue (ARR), growth and margin. Claude Academy's example, about a healthcare SaaS company, puts them this way:

```
Deal structure: $75M growth equity stake at 3.6x ARR entry, exit at 7.0x in year 5. Current metrics are $50M ARR growing 35% with 18% EBITDA margin.
```

The same prompt then lists its key questions, including "How do returns look if growth slows to 25% or 20%?"